MCP servers that a wrapper script adds with `--mcp-config` can be stopped by the child Claude Code process on a self-hosted runner (Team and Enterprise public beta). This affects stdio, HTTP, and SSE servers missing from an update of the control plane's delivered servers. It happens when a rebuilt environment passes `CLAUDE_CODE_REMOTE` but drops one of two companion variables, so forward all three runner-set values unmodified. One companion is `CLAUDE_CODE_ENVIRONMENT_KIND`. The other, requiring Claude Code v2.1.299 or later and pointing to the delivered-servers file in `CLAUDE_CONFIG_DIR`, is `CLAUDE_CODE_REMOTE_MCP_CONFIG`.